**Routing Claude Code in VS Code through an LLM gateway**

To send the Claude Code VS Code extension's requests through your organization's LLM gateway (its proxy in front of the model provider), you give the extension the gateway address and credential in your user settings. Run **Preferences: Open User Settings (JSON)**, then list each variable as a name/value object under `claudeCode.environmentVariables`:

```json
{
  "claudeCode.environmentVariables": [
    { "name": "ANTHROPIC_BASE_URL", "value": "https://llm-gateway.example.com" },
    { "name": "ANTHROPIC_AUTH_TOKEN", "value": "sk-gateway-key" }
  ]
}
```

One step remains once the file is saved: open the Command Palette and choose **Developer: Reload Window**, which puts the saved setting into effect.